Seeing 👀 on your github.com comment doesn't mean that Claude Code's PR Steward has started. In the case where the reaction appears and no label comes after it, placement is the first thing to verify: `@claude steward` has to open the comment, and the comment has to be top-level. After that, work through the remaining causes of PR Steward not starting. The missing label in this situation is `claude-pr-steward-watching`.